**Q: I've got a service account in my organization and want it attached to a particular workspace. Do I go through the workspace `members()` calls in the Rust SDK, like for a person?**

The Anthropic Rust SDK has a separate beta resource for that: `client.beta().organization().workspaces().service_accounts()`.

Call `add(ServiceAccountAddParams)` to put a service account into a workspace. It sends `POST /v1/organizations/workspaces/{workspace_id}/service_accounts` and, when awaited, returns a `BetaServiceAccountWorkspaceMember`.

To see which service accounts a workspace has, call `list(ServiceAccountListParams)`. It sends `GET` to that same path, `/v1/organizations/workspaces/{workspace_id}/service_accounts`, and returns `Page<BetaServiceAccountWorkspaceMember>`. The `members()` resource works with a different type, `BetaWorkspaceMember`, on the `/members` path, so keep the two apart in your code.